A freelance designer accepts an invitation to an agency's team plan. The next time he opens Claude in PowerPoint, his old chats about pitch decks are gone from the list, and he fears they were erased.

Claude for M365 files each conversation under an organization and an identity. When a user's organization changes, such as by joining or leaving a team plan, earlier conversations stop appearing but remain on disk under the previous organization. Something similar happens when a deployment moves between a Claude account sign-in and a third-party platform, in either direction: conversations stay on disk under the previous identity, and the add-in has no path to reach them. A move from a third-party platform to the Enterprise Admin Console is handled differently. Changing connection mode deletes nothing in Excel, PowerPoint, or Word, although Outlook conversations can be deleted.